Printing Claude's reply while it is being generated takes only a loop in the Anthropic Python SDK. Each text fragment is written with `end=""` so the fragments join up, and with `flush=True` so they appear at once. The fragments come from `stream.text_stream`, where `stream` is obtained by calling `client.messages.stream` with a model (here `claude-opus-5-6`), messages and `max_tokens`.

```python
client = anthropic.Anthropic()

with client.messages.stream(
    max_tokens=256,
    model="claude-opus-5-6",
    messages=[{"role": "user", "content": "Hello"}],
) as stream:
    for text in stream.text_stream:
        print(text, end="", flush=True)
```